Replaying history to reconstruct the present seemed clever to a developer at a catering company. His configuration snapshot starts from a baseline he wrote down once, applies every recorded settings change in order, and calls the result the company's current Claude configuration. Months later the snapshot disagrees with what colleagues see.

The method has a blind spot. In the Compliance API Activity Feed, activities such as `claude_organization_settings_updated` are written when someone saves a change to a setting. If Anthropic changes the default of a setting, the feed records no activity, so a replay has nothing to apply and drifts from reality.

The current value of a setting comes from the Get effective organization settings endpoint, which the snapshot should call directly. The Activity Feed remains useful for a different column: who saved a change and when.